To cut disk reads, the maintainer of a library room-reservation system moved a line to the top of his Python module, so the server's credential for Claude account login loads once at import.

That change works against how Sign in with Claude's client assertion is handled. The assertion is a short-lived JWT from the app's identity provider, used to authenticate to `auth.claude.com`, and the file that holds it rotates. A copy kept from startup misses each replacement, so the read belongs inside a function that runs on every call:

```python
import os
from pathlib import Path

def client_assertion() -> str:
    return Path(os.environ["CLIENT_ASSERTION_FILE"]).read_text().strip()
```

The `CLIENT_ASSERTION_FILE` environment variable holds the path of the file, not the JWT itself. Public clients, which have no assertion, leave this function out. Sign in with Claude is in beta and may change.